**Our "show reasoning" panel is blank since leaving Claude Opus 4.5**

*We never configured anything for it, honestly. Thinking was on and summaries just appeared. On `claude-opus-5-6` the panel has nothing in it. Did we break something?*

You were relying on a default that changed. With thinking on, Claude Opus 4.6, 4.5 and 4.1 summarize their reasoning by default. Claude Opus 5.6 returns `thinking` blocks empty unless the request says otherwise. Ask for summaries through the `display` field, shown here in Python:

```python
thinking = {"type": "adaptive", "display": "summarized"}
```

Expect the panel to hold more than reasoning. With `"summarized"`, Claude Opus 5.6 mixes in summaries of its progress updates, meaning the longer text it writes between tool calls. The summaries aren't the model's original wording, so use them only for display.